**I thought skills never load from directories listed in settings and that only `--add-dir` works. Still true?**

Not on Claude Code v2.1.349 or later. Skills, commands and subagents can load from a directory that you list under `permissions.additionalDirectories` in your project's `.claude/settings.local.json`, provided the directory lies outside your other working directories. You also need to trust both that directory and your project.

Two situations still call for the flag. If your project isn't in a Git repository, or if Git has ever tracked `.claude/settings.local.json`, pass the directory with `--add-dir` instead. Note the word "ever": removing the file from tracking today doesn't change the fact that Git tracked it earlier.